**Q: Cheaper route for avatar + product video in QuickDesign? What's the risk?**

The cheaper route in the QuickDesign skill (anthropics/claude-plugins-community) is "direct R2V multi-ref". For a UGC video where an avatar holds, wears or interacts with a product, the avatar and the product are passed as two separate `--reference-image` flags. Seedance R2V, the reference-to-video model, then composes the interaction during generation, with no Nano Banana image edit rendered beforehand.

The risk is that nobody sees the composition until the video lands. If the result doesn't show the avatar holding the product naturally, the skill says the segment is wasted.